**Q: In which setups does leaving the server off an MCP tool name in an Agent Skill hurt the most?**

The danger is greatest when multiple MCP (Model Context Protocol) servers are available. Without a server prefix, Claude might fail to locate the tool, and you may see a "tool not found" error. The rule isn't limited to that case, though: an Agent Skill should always use the qualified form `ServerName:tool_name`.

This line removes the ambiguity:

```markdown
Use the BigQuery:bigquery_schema tool to retrieve table schemas.
```

The part before the colon, `BigQuery`, is the MCP server's name. The part after it, `bigquery_schema`, is the tool within that server. Writing only `bigquery_schema` would name the tool without saying which server holds it.